**Our community group in Australia has just started trying out Claude and would like to learn more about staying safe online in general. Does the eSafety Commissioner offer anything for that, and would we have to pay for its advice?**

Education is one of its functions. The eSafety Commissioner, Australia's independent online safety regulator, empowers individuals and communities through training and education. It also produces information and advice that is free, evidence-based and easy to use, aimed at both general and diverse audiences. To see more, visit the Commissioner's website, which Anthropic links from the Claude Help Center article "Report a Concern: Australian DIS Standard compliance".